# Worked example: a CI job that runs Claude Code through Claude Models on Google Cloud (Anthropic managed)

A team wants its CI job to run Claude Code (v2.1.307 or later) against the Claude API that Anthropic operates through the team's Google Cloud project. The job authenticates with a service account key file.

The service account needs permission first. Like any Google account or service account that runs Claude Code with this offering, it must hold the `roles/claude.user` IAM role on the project.

Next comes the job's environment. `GOOGLE_APPLICATION_CREDENTIALS` holds the path of the key file. The three provider variables could go in the `env` block of the user settings file, `~/.claude/settings.json`, but the team is configuring a single job, so it sets them directly in that job:

```bash
export GOOGLE_APPLICATION_CREDENTIALS="/path/to/key.json"
export CLAUDE_CODE_USE_ANTHROPIC_GOOGLE_CLOUD=1
export ANTHROPIC_GOOGLE_CLOUD_PROJECT="my-project-id"
export ANTHROPIC_GOOGLE_CLOUD_WORKSPACE_ID="wrkspc_01ABCDEFGHIJKLMN"

claude auth status --text
claude -p "hello"
```

The path, the project ID and the `wrkspc_` value are placeholders for the team's own.

The last two commands test different things. `claude auth status --text` is what a CI job runs in place of `/status`, which a developer would type at the Claude Code prompt. Its `API provider` line should contain `on Google Cloud`, which shows that Claude Code selected this provider. `claude -p "hello"` then sends a real prompt. When a reply comes back, the team knows that the key file authenticates and that the service account's role is in place.